# Questions and Answers: The Scientific Problem Selection Skill for Claude

**What does the Scientific Problem Selection skill do?**

It helps scientists choose high-impact problems. The skill is a systematic workflow that accompanies a researcher from initial ideation through project execution.

**Where does the method come from?**

The workflow is based on Fischbach et al., 2024.

**I have two possible research directions, one safe and one ambitious. Can the skill help me compare them?**

Yes. Assessing the likelihood of success versus the potential impact of research directions is one of the things the skill is designed to collaborate on.

**Is it useful only before a project begins?**

No. Besides helping scientists identify new problems, the skill is designed to help them pivot strategically when a project that is already running hits a roadblock.

**What does it add to the way scientists usually choose problems?**

It offers a structured collaborator, so that a scientist does not have to rely solely on intuition or on ad hoc mentorship when selecting a problem, weighing its risk, or changing course.

**I downloaded the scientific-problem-selection ZIP, but Claude.ai shows no skills or Add option for uploading it. What should I do?**

An individual Claude user should search Settings for "Code execution" and make sure it is on. After that, the upload consists of opening skills in Claude, selecting Add, choosing the upload option, and selecting the skill zip file.

**Does that advice change on a Team or Enterprise plan?**

It does. On a Team or Enterprise plan, contact your team admin if skills or Add are missing.